**`inferenceVertexWorkforceAuthFlow` set to `broker`**

`inferenceVertexWorkforceAuthFlow` with the value `broker` makes Claude Desktop on 3P run Workforce Identity sign-in to Google Cloud's Agent Platform (formerly Vertex AI) through the OS identity broker instead of the system browser. The option applies on Windows and macOS when the identity provider is Microsoft Entra ID. With it, the `issuer` in `inferenceVertexWorkforceOidc` must be `https://login.microsoftonline.com/TENANT_ID/v2.0`. No loopback redirect URI is needed for this sign-in, and the app still performs the same token exchange at `sts.googleapis.com`.